The `device-control-document` is one of the places where the Allotrope Simple Model (ASM) records environmental conditions that affect measurement quality; the alternative is a technique-specific location. The Field Classification Guide, from the instrument-data-to-allotrope skill in Anthropic's bio-research plugin, maps ambient temperature to `ambient-temperature`, humidity to `ambient-relative-humidity`, column temperature to `compartment-temperature` and sample temperature to `sample-temperature`. Electrophoresis temperature is listed as technique-specific.